**Q: I usually run one Claude Code conversation at a time and watch it closely. When would agent view actually be worth using?**

It pays off when you have several independent tasks that Claude can handle without you following every step. Suppose you have a bug to fix, a pull request to review, and a flaky test to investigate. Open agent view with `claude agents`, dispatch those as three background sessions, and each becomes a row.

You then keep working in another window. The table gives you each session's state at a glance, which saves scrolling through transcripts, and you come back when a row needs your input or has a result. For more direct work in one session, attach to its row to enter the full conversation. Agent view is currently in research preview.